**Set `supportsFastMode` to true, Claude Desktop is up to date, users still can't switch fast mode on. What should I check in my model list?**

Two things in `inferenceModels` commonly block fast mode in Code sessions on Claude Desktop on third-party (3P) 20.10192.0 or later.

First, look for several entries that refer to one Claude model. All of them must have `supportsFastMode` set to `true`. If one is unmarked, users can't turn on fast mode for any of those entries.

Second, look at how the model ID ends. Users can't turn on fast mode for an entry whose ID ends in a hyphen and a date, in the form `-YYYYMMDD`.

If neither applies, confirm that your provider offers fast mode for that model.